The host check is step 1 of the OpenShell quickstart for Claude Managed Agents in anthropics/claude-quickstarts. It confirms that the machine has Docker 28 or later, `jq` 1.6 or later, the `ant` CLI 2.0 or later, and a login reported by `ant auth status`. A Linux host also needs kernel 6.2 or later.

```sh
docker version --format '{{.Server.Version}}'   # 28 or later
jq --version                                    # 1.6 or later
ant --version                                   # 2.0 or later
ant auth status                                 # shows a login
uname -r                                        # Linux: 6.2 or later
```